**We've done plenty of OAuth. For Claude's Enterprise Managed Auth, is matching the issuer's hostname against our registered list good enough?**

No. With Enterprise Managed Auth (auto-connect, on Claude Team and Enterprise plans), your authorization server must refuse an identity assertion, the signed JWT that Claude presents, whenever its `iss` is one that no customer workspace has registered. That includes an `iss` that differs from a registered issuer only in its path, which a hostname comparison would wrongly accept. Claude issuer URLs have the form `https://identity.anthropic.com/issuers/<issuer-id>`, so the path identifies the issuer.

Past registration doesn't count either. If a workspace has removed an issuer or replaced it with another, assertions carrying the old `iss` must be refused. Test all three cases before launch: unregistered, path-only difference, and removed or replaced.